**$0.25 for a million cached tokens**

Reading one million tokens from the prompt cache costs $0.25 USD when the model is Claude Fable 5.1, or 2.5 percent of what the same model charges for input. At that rate, an agent that compacts (shortens) its history early to reduce spending may strike a poor balance between cost and intelligence, so later compaction points are worth testing. Do not apply the number elsewhere: this is Claude Fable 5.1's cache read price, and the price of a cache read varies from model to model.